**`MissingRequiredClientCapabilityError`**

`MissingRequiredClientCapabilityError` is the JSON-RPC error that a Model Context Protocol (MCP) server returns when a request needs a capability the client did not declare. SEP-2575 (Final, created 2025-06-18) gives it code `-32021`, and `error.data.requiredCapabilities` lists what the server requires to process the request. The SEP is a historical record; the current specification is authoritative. The TypeScript schema:

```ts
export const MISSING_REQUIRED_CLIENT_CAPABILITY = -32021;

export interface MissingRequiredClientCapabilityError extends Omit<
  JSONRPCErrorResponse,
  "error"
> {
  error: Error & {
    code: typeof MISSING_REQUIRED_CLIENT_CAPABILITY;
    data: {
      requiredCapabilities: ClientCapabilities;
    };
  };
}
```